Each website sets its own policy on keeping request data, and that holds when the visitor is the Claude API retrieving a page for Claude. A publisher might therefore hold on to the URL that was fetched along with request metadata. This applies to the web fetch tool despite its Zero Data Retention eligibility, which itself has restrictions for Covered Models and excludes Legacy ZDR and EFS ZDR by default from `web_fetch_20260209` onward. The fetched content reaches the developer in the API response.